Credentials, remote servers and tool access are the three areas a plugin author is told to secure when building for Claude Cowork, and each has a matching measure: environment variables for the first, HTTPS for the second and least-privilege access (no more than is needed) for the third. These recommendations form the "Security" item in the best practices of create-cowork-plugin, a skill inside the cowork-plugin-management plugin of Anthropic's knowledge-work-plugins repository on GitHub.